**Does Auto-fix in Claude Desktop only deal with red CI, or will it pick up reviewer comments too? And would it act on a comment from just anybody?**

**Auto-fix**, found in the **⋯** menu beside the pull request's title in the **Changes** card of the Code tab, has Claude fix CI checks that fail. In a local, SSH, or WSL session it goes further, and Claude also addresses new review comments.

Not every commenter counts. The comment must come from someone other than you, and that author must either have push access to the repository or be a GitHub App. A comment from an account meeting neither condition doesn't qualify. PR monitoring also depends on the GitHub CLI (`gh`) being installed and authenticated on your machine.